# Why the Message Batches API has no use for streaming or Fast mode

The Message Batches API returns Claude's results as a single file, not as a stream, which makes `stream: true` invalid in a batched request. The `speed` parameter, which belongs to Fast mode, is invalid as well. Fast mode tunes synchronous latency, and batch processing is asynchronous, so that tuning does not apply. Either setting in a batch request leads to a validation error.